Computer use in the Messages API does not give Claude a connection to the desktop. All Claude produces is a response with tool calls in it, meaning requests for actions such as taking a screenshot or clicking. The developer's program, the one that calls the Messages API, performs each requested action on the desktop and returns the result to Claude. Claude asks, and the program acts.